# What cancelling a paid Claude plan does to credits and limit resets

A person leaving a paid Claude plan may be holding three kinds of leftover value: purchased usage credits, included monthly API credits, and unused limit resets. Each follows a different rule.

**Usage credits** are credits that the subscriber has bought. Cancelling a Pro, Max, or Ultra subscription does not refund them. The balance remains on the account, yet it can be spent only while a paid plan is active.

**Monthly API credits** come included with Max, Ultra, and Team plans. Because nobody purchases them, there is nothing to refund. They also have a short life: each batch expires when its billing cycle ends. Once a Max, Ultra, or Team plan is cancelled or refunded, no new monthly credits arrive, while those already on the account can still be used until they expire.

**Limit resets** that haven't been used should be spent before the cancelled plan ends. Anthropic can't guarantee that they will be there if the person later resubscribes.

| Leftover | Refunded on cancellation? | After cancelling |
|---|---|---|
| Purchased usage credits | No | The balance stays, usable only with an active paid plan. |
| Monthly API credits (Max, Ultra, Team) | No, since they weren't purchased | New credits stop, and existing ones last until they expire. |

Of the three, the purchased usage credit balance is the one that stays on the account, whereas monthly API credits expire and limit resets carry no guarantee.